**Incident write-up: two settings vanished from experimental sessions**

*What was observed.* A team using Claude Managed Agents had an agent whose `model` object set both an `effort` level and an `inference_geo` pin. Sessions created from the plain agent ID used both settings. Sessions from a new experiment script used neither.

*What the script did.* It created sessions with the `agent_with_overrides` form, which replaces parts of an agent's configuration for a single session without versioning the agent. The override supplied only a model ID.

*Cause.* A value in an override replaces the agent's value in full, and for `model` that means the whole object. Two consequences followed:

- The agent's `effort` was not carried over, so each session ran at the override model's default effort level.
- The override omitted `inference_geo`, which cleared the agent's geo pin for those sessions. They followed the workspace's default inference geo.

*Fix.* The script now restates both fields inside the override's `model` object. In the Python SDK, with `effort_level` and `geo` holding the intended values:

```python
session = client.beta.sessions.create(
    agent={
        "type": "agent_with_overrides",
        "id": agent.id,
        "model": {
            "id": "claude-opus-5-6",
            "effort": effort_level,
            "inference_geo": geo,
        },
    },
    environment_id=environment_id,
)
```

*Checks that now apply.* An `inference_geo` given in a `model` override is applied, and the overridden value is validated against the workspace's `allowed_inference_geos` when the session is created. An effort level that the model doesn't support produces a 400 error.

*Follow-up.* Experiments that change only `system`, `tools`, `mcp_servers` or `skills` now omit `model` entirely, so they inherit the agent's `model` value from the referenced version.